An IT administrator, Priya, has just set up a new Claude Enterprise organization. An analyst reports that Claude builds Excel files fine but can't install an extra library for a charting task.

This matches the defaults. For new Enterprise plan organizations, code execution and file creation, the feature that lets Claude run code to create files, is enabled by default, while its network access setting, **Allow network egress**, is off by default.

If Priya is an organization owner, she makes changes in **Organization settings > Capabilities**. There she can enable network access and configure network access controls, including domain whitelisting, which means listing the specific domains Claude may reach. She can also disable the feature entirely with the **Code execution and file creation** toggle.